**Didn't `2026-10-21` arrive back in version 10?**

*I remember version 10 being the big one for the `Anthropic` C# package, so I figured that's where Claude API version `2026-10-21` came in. Right?*

You're thinking of a different milestone. Version 10 and later is where the `Anthropic` package on NuGet is the official Anthropic SDK for C#. API version `2026-10-21` came later: 13.0.0 is the first release of the C# SDK whose requests use it. Packages with a major number below 13 use the API version that was current when their own major version was released. If you're on 10, 11 or 12 and want `2026-10-21`, upgrade to 13.0.0 and follow the guide "Migrating to API version 2026-10-21".